Three credentials sit in one end user's Claude Managed Agents (beta) vault, and all three need their secrets removed while their records stay on file for auditing. Handling them one at a time is unnecessary. A single operation on the vault purges each stored secret and keeps each record, however many credentials the vault contains. That operation is archiving the vault, done with `POST /v1/vaults/{id}/archive`.